At an online shop, changes to the payments API keep merging after two approvals from people who never work on payments. Amara, the engineering manager, wants two people on those changes and wants one of them to come from the payments team.

A Claude Approvals policy in `.claude/approvals.yml` can require this with two named values. Under `locals`, `payments_owner` describes one person from `acme/payments`, and `"!pr/authors"` keeps the pull request's known authors out of that set. The `strict` local holds a whole verdict that refers to `"@payments_owner"`, and the rule copies it with `use`.

```yaml
version: 1
locals:
  payments_owner: { count: 1, from: [acme/payments, "!pr/authors"] }
  strict:
    verdict: { claude: comments, seats: [{ count: 2, from: humans }, "@payments_owner"] }
rules:
  - purpose: "The payments API takes two people, one of them a payments owner."
    paths: ["services/payments/api/**"]
    use: ["@strict"]
```

Pull requests that change `services/payments/api/` now need two people, one of them a payments owner.